**`--load-progress` in MCP Inspector load tests**

`--load-progress <sec>` sets how often a command-line MCP Inspector load test writes a progress line to stderr; the default is `5`. Each line gives the totals so far, the completion rate, and the p50 and p99 latency of successful calls over the last interval. Lines carry the prefix `warm-up` during a warm-up and `stage N` during a stepped run. `--quiet` disables them, and they never go to stdout.

```
[load 12.0s] 1234 calls (1230 ok, 4 failed), 102.3/s, p50 12.1 / p99 40.2 ms
```